**Letting Claude Code call models through Amazon Bedrock**

To run Claude Code through Amazon Bedrock, an AWS identity needs permission to invoke models and to look up inference profiles. Invocation comes from `bedrock:InvokeModel` and `bedrock:InvokeModelWithResponseStream`, and profile lookup comes from `bedrock:ListInferenceProfiles` and `bedrock:GetInferenceProfile`. Grant all four on `arn:aws:bedrock:*:*:inference-profile/*`, `arn:aws:bedrock:*:*:application-inference-profile/*`, and `arn:aws:bedrock:*:*:foundation-model/*`. An administrator who wants a more restrictive grant can limit the resources to the ARNs of particular inference profiles. In the IAM policy for Claude Code, this statement has the Sid `AllowModelAndInferenceProfileAccess`.